**Removing a "reason deeply" toggle from the interface**

Marta's firewall rule checker has a toggle that is meant to turn the model's deliberation on for tangled rule sets and off for simple ones. She is connecting the tool to Claude Mythos 5, which her verified organization can use, and wonders what the toggle should map to.

There is no off position. Claude Mythos 5 uses adaptive thinking, in which the model decides how much to think, and on this model it is always on. What Marta can steer is the effort parameter, which guides that decision. On the Claude API, effort defaults to `high` for `claude-mythos-5`, so a request that leaves it unset runs at `high`. Her toggle makes more sense as a control for the effort value than as a switch for thinking itself.